**I set `prefix_mismatch_behavior` to `"error"`, expecting a 400 when we downgrade from Claude Fable 5.1 to Claude Opus 5. I get a 200. How do I see what happened?**

That setting governs edited histories on the Claude API. A `thinking` block that the current model cannot read is simply dropped, and as of 2026-09-03 the request returns 200 in both `"error"` and `"drop_block"` modes. To see the drops, turn on the preserved thinking beta header. Each dropped block is then reported like this, with `path` identifying the block:

```
{"type": "thinking_dropped", "reason": "model_binding_mismatch", "path": ...}
```

Don't look for a diagnosis header. It belongs to the prefix check, the separate test that the conversation before a block is unchanged, and a model switch does not produce one.